**Q: Porting Managed Agents vault code from Python to Go, with a PHP service next. Do the snake_case field names carry over?**

They don't; each SDK uses its own casing for these beta vault fields (header `managed-agents-2026-04-01`).

| Python | Java | PHP | C# | Go |
|---|---|---|---|---|
| `display_name` | `displayName` | `displayName` | `DisplayName` | `DisplayName` |
| `secret_name` | `secretName` | `secretName` | `SecretName` | `SecretName` |
| `allowed_hosts` | `allowedHosts` | `allowedHosts` | `AllowedHosts` | `AllowedHosts` |
| `mcp_server_url` | `mcpServerUrl` | `mcpServerURL` | `McpServerUrl` | `MCPServerURL` |

For most fields, Java and PHP share one spelling while C# and Go share another. The MCP server URL field is the one to watch, since all four languages spell it differently. In Go it is `MCPServerURL`, and in PHP it is `mcpServerURL`.